**No recurrence found does not mean a one-off**

Finding no earlier occurrence of a problem does not show that a nonconformance, meaning a finding that violates a requirement, was an isolated event. For that reason Claude is instructed to state plainly that there is no prior history whenever the history search turns up none. The instruction appears among the edge cases and failure modes of `inspection-to-capa`, which is Chain 2 of Anthropic's Claude for Manufacturing plugin.